**`sts:TagSession` for GitHub Actions role assumption**

`sts:TagSession` is an IAM permission that, according to LEARNINGS.md in `anthropics/riv2025-long-horizon-coding-agent-demo`, a GitHub Actions IAM user needs together with `sts:AssumeRole` when `role-to-assume` is configured in `aws-actions/configure-aws-credentials@v4`. During the documented deployment to a new AWS account, the IAM user could call `sts:AssumeRole` but not `sts:TagSession`. The fix was to add `sts:TagSession` alongside `sts:AssumeRole` in that user's policy.